**I know the URL validation for web fetch in the Messages API. Is Managed Agents identical, and does that check make a domain allowlist redundant?**

No on both counts. The Messages API applies a similar rule, but its list of accepted sources is different, so don't carry your assumptions over. In Claude Managed Agents (beta), `web_fetch` opens only URLs that have already appeared in the session. The benefit is a lower chance that injected text gets a URL built with private data in it. New URLs can still enter through end-user text, search results, fetched pages and custom tool results, though. For that reason, `allowed_domains`, the list of sites the tool may fetch from, has to remain set on `web_fetch`.